An event agency has two small apps in mind. Chloe's public web page will display the people presenting at a client's Zoom Events festival, and Ibrahim's back-office tool will add, edit and remove those presenters. They want to know what permission each app should request.

The Zoom plugin's classic OAuth scopes reference, in Anthropic's knowledge-work-plugins repository, splits speaker access in two. Chloe's page needs a read scope, `zoom_events_speakers:read` or `zoom_events_speakers:read:admin`, described as "View event speaker information". These cover List speakers and Get a speaker.

Ibrahim's tool needs a write scope, `zoom_events_speakers:write` or `zoom_events_speakers:write:admin`, described as "Manage event speaker information". These cover Create a speaker, Update a speaker and Delete a speaker. List speakers appears only under the read scopes, so a tool that also shows the current roster would look to a read scope for that call.